With the Addepar MCP connector from the Claude marketplace, investment professionals can use Claude to review transactions, to identify trends across clients, or to gather the data needed to prepare for a quarterly review. The connector brings the firm's Addepar portfolio data into Claude, where these requests are made in plain language.